Hamid, a marketing coordinator, gets uneven results from Claude when drafting campaign copy. He has been collecting tips from coworkers in a notes file and would prefer a proper course on writing better instructions.

The skill he wants is prompt engineering, the practice of writing and refining the prompts given to a model. A reference answer in the evaluation of the Claude Cookbook guide "Retrieval augmented generation" (July 2, 2024) named two recommended ways to learn it with Claude: the GitHub prompting tutorial and the Google Sheets prompting tutorial.

In that recorded run, an answer generated by Claude 3 Haiku described the GitHub tutorial as "example-filled" and the Google Sheets one as a "lighter weight version," and the judge model marked it correct. Hamid could begin with the Google Sheets tutorial for the lighter option. The recommendation dates from July 2024.